To see what Claude ran in its sandbox during a Messages API call with the code execution tool, read the response content in order: commands alternate with their tool result blocks, and Claude's text follows. The commands appear as blocks of type `server_tool_use`. To keep working in the same sandbox on a later request, take the reusable identifier found at the response's top level, the `id` of the `container` object.